**Losing system and messages caches while tools survive**

Claude API prompt caching has tools, system and messages tiers, and one pattern of miss spares only the first. Cached tool definitions remain valid, while the system prompt and the conversation history have to be processed again. Rewriting text in the top-level `system` field produces this pattern. So do three settings that are easier to overlook because they are not prompt text: a different `speed`, web search turned on or off, and citations turned on or off.